`.mcp.json` is the file through which the `code-quality` template of the create-cowork-plugin skill, in Anthropic's knowledge-work-plugins repository, connects to GitHub. It holds an `mcpServers` object with one entry, `github`, whose `type` is `"http"` and whose `url` is `"https://api.githubcopilot.com/mcp/"`. The complete file reads:

```json
{
  "mcpServers": {
    "github": {
      "type": "http",
      "url": "https://api.githubcopilot.com/mcp/"
    }
  }
}
```